**Q: Two odd things in Claude Code: `#123` isn't clickable anymore, and `/voice` is gone from my slash commands. Are these bugs?**

Both match deliberate changes in Claude Code 2.1.84. Issue and pull request references now become clickable links only when written in the full form `owner/repo#123`. A bare `#123` is no longer auto-linked.

The same release began hiding slash commands that are unavailable for your current auth setup instead of showing them. Examples include `/voice`, `/mobile`, `/chrome` and `/upgrade`. If `/voice` isn't available with your current authentication, Claude Code 2.1.84 and later leave it out of view.